**What happens while the orchestrator drains**

Systems administrator Ingrid tells the orchestrator to stop, sees it still running, and is tempted to send the signal again. It belongs to a Claude Code self-hosted environment (public beta on Team and Enterprise plans) and was started with `--shutdown-drain-sec` (Claude Code v2.1.299 or later), which gives running `spawn-runner` hooks time to finish after `SIGTERM`.

The delay is expected. The orchestrator exits once the poll already sent and every hook have finished. If the drain seconds run out first, hooks still running get `SIGTERM` and the orchestrator exits. A second `SIGTERM`, or any `SIGINT`, does the same without waiting, so repeating the signal would cut off the hooks she meant to protect.

Ingrid waits, then reads the log line containing `[runner:orchestrator] stop summary:`, which counts hooks and spawn requests by how each one ended.